How many cache markers remain for a follow-up turn? A developer of a home-renovation estimator asks this after a small request, holding one new message, is rejected with a 400 error. The opening request had two markers on tool definitions, one on the system prompt and a request-wide caching setting. The follow-up added one more on its message.

With message threads (beta header `message-threads-2026-08-12`), any Messages API request that has the `thread` field may carry at most 4 `cache_control` breakpoints. One too many returns a 400 with the code `thread_unsupported_request`. The top-level `cache_control` counts as one. Breakpoints on the create request's `system` and `tools` count again on each continue request, even though those fields aren't sent. Breakpoints on earlier stored messages don't count.

The estimator's tally is two plus one plus one, so the new marker was the fifth. Dropping it brings the request back to 4.